**Recommended replacements for Claude Opus 4.5 and Claude Sonnet 4.5**

The recommended replacement models for Claude Opus 4.5 and Claude Sonnet 4.5 don't accept a prefill, which is a developer-written `assistant` message at the end of `messages`. Migrating Messages API code means removing that message so that a `user` message comes last. What takes over depends on the goal: structured outputs for JSON that follows a schema, a format description in the system prompt for other formats, or a system prompt request for a direct answer to drop a preamble.